**Q: Why would a Canva preview in chat turn into a broken "Show Image" box?**

The canva-creator skill in Anthropic's small-business plugin traces this to the type of URL. According to the skill, Canva's autofill responses (the results of filling a template with text and images) return thumbnail URLs on `design.canva.ai`, and those expire within minutes. Embedding them as markdown images produces the broken "Show Image" placeholders.

Permanent export URLs behave differently. The skill says that URLs from `export-download.canva.com`, or those obtained through the `export-design` MCP tool, do not expire, and it treats them as the only type of preview URL that is safe to embed.